**Q: Are MCP servers always something hosted on the internet? I just want to expose some files on my laptop.**

They don't have to be remote. A Model Context Protocol (MCP) server can be a local process or a remote service. A server for files and Git, or one for a database, can run on your own machine, while a server for external APIs might be reached over the internet.

Wherever it runs, the server's role is the same: it supplies specialized context and capabilities by exposing resources, tools and prompts through MCP primitives. Each server works independently, keeps to a focused set of responsibilities, and must respect security constraints. A local files server fits that model well.